A client that executes calls for a Claude Managed Agents (beta) session should note each call it begins, because that note is needed after a dropped connection. A call that was started but not yet answered has no result in the session's event history, so the history alone would make it look untouched. On reconnect, the client leaves alone any call with a result and any call in its own started record, and it answers the remainder. This check belongs with the history fetch of the consolidation pattern; async tools come with their own reconnect guidance.